**Can I create and delete API keys under `client.organization`?**

*I've scripted plenty of admin tasks before, so I expected full create, read, update and delete support for organization API keys in the Anthropic Python SDK. Which method mints a new key?*

None of the listed methods does. The SDK's method reference shows three operations on `client.organization.api_keys`, and neither create nor delete is among them. You can read one key with `retrieve(api_key_id)` (GET /v1/organizations/api_keys/{api_key_id}) and change one with `update(api_key_id, **params)` (POST /v1/organizations/api_keys/{api_key_id}); both return an `APIKey`. To see the keys together, `list(**params)` sends GET /v1/organizations/api_keys and returns `SyncPage[APIKey]`.

```python
key = client.organization.api_keys.retrieve(api_key_id)
key = client.organization.api_keys.update(api_key_id, **params)
keys = client.organization.api_keys.list(**params)
```